**Q: I'm new to Zoom RTMS. I signed my first WebSocket handshake and it went through, so I assume the media socket doesn't need a signature of its own. Is that right?**

No, it needs one too. Zoom RTMS uses two WebSocket connections: a signaling connection for authentication, session control and heartbeats, and a media connection that carries audio, video, transcript, chat and screen share data. The RTMS connection architecture guide in the partner-built Zoom plugin for Claude, kept in Anthropic's `anthropics/knowledge-work-plugins` repository, states that both handshakes require an HMAC-SHA256 signature. Your signaling handshake request (message type 1) is signed, and so is your media handshake request (message type 3). This two-connection design is identical for meetings, webinars and Video SDK sessions.